When deciding what belongs where in a listener of the Claude Agent SDK email-agent demo (anthropics/claude-agent-sdk-demos), sort the work by its kind. Categorizing a message, reading its sentiment or extracting data from it are nuanced judgments, so they go to a Claude subagent. Branching logic and the email operations themselves stay in the TypeScript listener. The demo sums up this split in one rule: control flow lives in code, and intelligence is delegated to AI.